**Reference card: visual choices in the `<frontend_aesthetics>` system prompt**

Anthropic's prompting guide for Claude includes a sample system prompt, enclosed in `<frontend_aesthetics>` tags, for developers who want distinctive and creative front ends. It opens by telling Claude that it tends to converge toward generic, "on distribution" outputs, and it then lists four focus areas: typography, color and theme, motion, and backgrounds. This card covers the three areas that concern static appearance.

| Area | What the prompt asks for | What it rejects |
| --- | --- | --- |
| Typography | Fonts that are beautiful, unique and interesting | Inter, Roboto, Arial and system fonts |
| Color and theme | One cohesive aesthetic, CSS variables, and dominant colors with sharp accents | Timid, evenly distributed palettes and purple gradients on white backgrounds |
| Backgrounds | Atmosphere and depth | Solid colors used by default |

**Fonts.** Dropping the four overused families does not settle the matter. The last lines of the prompt warn Claude that it still lands on common picks from one generation to the next, and they give Space Grotesk as the example.

**Color.** CSS variables are requested for consistency. For inspiration, the prompt sends Claude to IDE themes and to cultural aesthetics.

**Backgrounds.** Three techniques are named: layering CSS gradients, using geometric patterns, and adding contextual effects that match the overall aesthetic.

Gradients appear on both sides of the card. Layered CSS gradients are a recommended way to give a background depth, while purple gradients on white backgrounds are singled out as a clichéd color scheme.